A post-earnings update report can be generated in Cowork, with the financial services plugins installed, by giving a company and a quarter to the Skill `/earnings [company] [quarter]`. Valuing a business with a discounted cash flow (DCF) model calls for `/dcf [company]`. When the task is a comparable company analysis, the Skill to invoke is `/comps [company]`. Whichever of the three is used, a qualified professional should review the AI-generated analysis before it goes into a decision.